To practice the Creative Value Lens, the tool from Claude Academy's AI Fluency for Creative Work course that names three kinds of creative value, learners apply it to three real works they made. Each work is rated for Expression, Connection and Distinctiveness, with an explanation about that particular piece and not about its category. The exercise is titled "Your Work Through the Lens."